**`pptx` skill: complete Python call on Claude Opus 5.6**

`pptx` identifies the Anthropic pre-built Agent Skill for presentations; an Agent Skill is a set of instructions and files that Claude loads for a task. The Messages API call below names the skill in `container`, supplies the code execution tool that runs it, and allows 16000 output tokens. No beta header is involved.

```python
response = client.messages.create(
    model="claude-opus-5-6", max_tokens=16000,
    container={"skills": [{"type": "anthropic", "skill_id": "pptx", "version": "latest"}]},
    tools=[{"type": "code_execution_20260521", "name": "code_execution"}],
    messages=[{"role": "user", "content": "Create a 3-slide presentation on X"}],
)
```